How does Java code receive agent messages, tool calls and status changes from a running Claude Managed Agents session? They arrive over SSE (server-sent events), on a stream tied to one session ID. With the Anthropic Java SDK, a program opens that stream inside the parentheses of a `try` so that Java's try-with-resources handling owns it. The method to call, on the beta session events service, is `streamStreaming`:

```java
try (var stream = client.beta().sessions().events().streamStreaming(session.id())) {
    for (var event : stream) { // direct iteration needs Java SDK 3.3.0+
        if (event.isSessionStatusTerminated()) break;
    }
}
```